Three Claude workspaces at an HVAC dispatch company still point at a bucket that the team wants to give up, and the admin prefers clicking through a page to writing API calls. The bucket is customer-owned storage for Enterprise Frontier Safeguards (EFS, in beta), and the Claude Console handles the move one workspace at a time.

On each workspace's **Data retention** page, the admin picks one of these:

- Another bucket under **Sealed Safety Data storage**, after talking to the Anthropic account team.
- The **Anthropic managed** card.
- The **Legacy ZDR** (Zero Data Retention) card, if it is listed.

Either card takes the workspace off EFS. A second setting needs a look before saving: if **Safety Case and Transcript storage** still shows the old bucket, it must change too. Open Safety Cases should be answered and closed before any of this.